**CRIS: what is it, and do I configure it for Claude on Bedrock?**

CRIS stands for cross-region inference, the AWS mechanism that routes Claude requests on Amazon Bedrock. Your control over it is the prefix of the inference profile ID, the part before the base model ID. In `eu.anthropic.claude-haiku-5-5`, the `eu` sets where AWS routes that Claude Haiku 5.5 request. Anthropic's table covers five prefixes: `global`, `us`, `eu`, `jp` and `au`. Each model takes its own subset, and AWS adds prefixes over a model's life, so AWS's Anthropic model cards can differ from that table. To print the profile IDs callable from a region, substitute your region here:

```bash
aws bedrock list-inference-profiles --region us-west-2
```